Anyone looking for the Billing page or the Usage page of a Claude Team or Enterprise organization will find both in the same place under the new Organization settings menu. The two pages are grouped together in a section called Spend. Choosing that section's name in the menu brings them into view for people who already had those pages.